**An older project of ours sends `interleaved-thinking-2025-05-14`. Doesn't every Claude model need that header to reason between tool calls?**

No. That beta header is required on the Messages API for two models, Claude Opus 4.5 and Claude Haiku 4.5. They interleave only when you use extended thinking, which is deprecated, together with the beta. The general rule is that interleaved thinking (thinking between tool calls) needs a beta when it runs with extended thinking.

On models where the feature is available rather than in beta, such as Claude Opus 5.6 on the Claude API, it is part of adaptive thinking and on by default in the Messages API. Keep the header if the project still runs on Claude Opus 4.5 or Claude Haiku 4.5.